Dmitri looks after monitoring for a game studio and runs his own collector for telemetry. He wants Claude Code's data to reach it without a detour, and he wants to see who used the desktop tools as clearly as he sees terminal users.

Claude Code 2.1.265 addressed both. Claude apps gateway sessions now export OpenTelemetry directly to a collector that the gateway's managed settings name in `OTEL_EXPORTER_OTLP_ENDPOINT`, instead of sending it through the gateway's relay. Dmitri names his collector there; sessions without a named collector still use the relay.

The same release added `user.email` and `user.groups` to the telemetry that Claude Desktop and Cowork send through a Claude apps gateway. Those fields match what terminal sessions send, so Dmitri can see the user's email and groups for desktop, Cowork and terminal activity.